**The identity file and starter files of a plugin**

A university lab manager is assembling a small Claude Code plugin for her research group. She wants to know where its name, version and author get recorded, and what else is set up at the start.

In the plugin-dev plugin, Phase 4 of `/plugin-dev:create-plugin` has Claude write a manifest called plugin.json with the Write tool, following this template:

```json
{
  "name": "plugin-name",
  "version": "0.1.0",
  "description": "[brief description]",
  "author": {
    "name": "[author from user or default]",
    "email": "[email or default]"
  }
}
```

The version starts at "0.1.0", and `author` is an object with `name` and `email`. Three steps follow the manifest. Claude creates a README.md template, adds a .gitignore if needed (for example for `.claude/*.local.md`), and initializes a git repo if it is creating a new directory.